**User role and work-product headers in the corporate-legal plugin**

In Anthropic's corporate-legal plugin (anthropics/claude-for-legal), the user role recorded during the cold-start interview, the plugin's setup conversation, controls the work-product header. That header appears on every memo, consent, minutes draft and diligence memo. When the day-to-day user is a lawyer or legal professional, outputs carry the privilege header. When the user is a non-lawyer, outputs instead carry a header reading "research notes, review with counsel."